**Some of our designers have no GitHub account. I serve `marketplace.json` from a URL and they can add it fine, but one plugin won't install. Why?**

Adding the catalog and installing a plugin are separate fetches. People without a git-host account can add a Claude Code marketplace served as a `marketplace.json` URL, or one in a shared directory, where a `directory` marketplace requires nothing beyond read access to the path. Installing, however, means reaching whatever source that plugin's entry names. If the entry points at a private `github` repository, Claude Code retrieves it with the same non-interactive `git` used for git-hosted marketplaces, and your designers have no credentials for it. Switch that entry to something they can reach, such as an `archive` zip or a public repository given as an `https://` URL.